**I have a 300KB runbook I want my Claude agent to remember. Can I drop it into a memory store as one item?**

Not as a single memory. In Claude Managed Agents (beta), a memory is an individual text document inside a memory store, and each one is limited to 100KB. Your runbook needs to be split into several memories that each stay within that size.

Every memory has two handles. It sits at a `path`, which you choose on creation, and it has an ID of the form `mem_...`, which reads, updates and deletes use. Give each piece of the runbook its own path, because creating at an occupied path returns `409` with `memory_path_conflict_error`. A shared path prefix lets you list the pieces together with the `path_prefix` filter.